**Q: Managed Agents plus self-hosted sandboxes. Which providers have both?**

Only the first-party Claude API and Claude Platform on AWS, the Anthropic-operated offering, have both. Each feature is in beta.

Amazon Bedrock has half of the pair. Claude Managed Agents is available there in beta, but it uses a different SDK client and offers fewer features; details are at https://platform.claude.com/docs/en/managed-agents/amazon-bedrock.md. Self-hosted sandboxes are not supported on Bedrock. Google Cloud Vertex AI and Microsoft Foundry support neither feature.

If you want to stay on AWS and need self-hosted sandboxes, pick Claude Platform on AWS over Bedrock, and review its limits for self-hosted environments, which include different worker authentication and no memory stores.